Two colleagues at a marketing firm compare Macs and find different versions of Claude installed. Jonas, who gives client presentations, wants as few surprises as possible. Mei likes trying new features as soon as they ship.

The setting that matters is the release channel in Claude Desktop, which determines which version the app gets when it updates. Release channels are available on all plans in Claude for Mac and Claude for Windows, but not on Linux, Microsoft Store installs, or computers where IT has set a Claude policy.

- **Stable** is the default. It gets new versions less often, after more testing, so it's more reliable. Fixes and features can arrive a few days later than on Latest.
- **Latest** gets a new version about once a day. Fixes and features come sooner, but it can be less reliable than Stable.

Jonas stays on Stable, and Mei chooses Latest under Settings > Desktop app.